A script that removes Claude Code plugins can detect an uninstall blocked by settings that might still switch the plugin on. In that situation `claude plugin uninstall` ends with exit code 1 and the plugin stays installed. The error message names the settings file involved; hand-edit the plugin out of its `enabledPlugins`, or repair or replace the file, before retrying the uninstall. Passing `--json` gives the machine-readable marker, `failureCode: "settings_still_on"`.